A consultant sets up the Linear × Claude Managed Agents quickstart from anthropics/claude-quickstarts in an Anthropic workspace that a colleague has already used, and `ant apply` fails with 409 on the environment.

Environment names are unique per workspace, and `quickstart-linear-assistant-env` already exists there, usually from an earlier run of the quickstart's old `agents/setup.sh`. The environment is created first, so the agent was not created either, and `ant apply` can't adopt an existing resource.

For a fresh environment, she changes `name` in `environments/linear-assistant.yaml` and reruns:

```bash
ant apply agents environments
```

To reuse the existing one, she deletes `environments/linear-assistant.yaml`, sets the existing environment's ID as `CLAUDE_ENVIRONMENT_ID` in `.env`, and runs:

```bash
ant apply agents
```